The email guidance in canva-creator, a skill from Anthropic's small-business plugin, sets three rules beyond length. Claude uses the same tone markers as the campaign's social copy. Each email carries one call to action (CTA), chosen as the most important action and placed in the lead. The text makes no image references such as "see image above," since an owner who wants visuals adds them in their own email tool.